`stream.text_stream` yields the response text of a streamed Claude Messages API call in the Python SDK, where `stream` is the object opened by `client.messages.stream()`. It suits code that only prints the reply, including requests that define tools.

```python
for text in stream.text_stream:
    print(text, end="", flush=True)
```

The same object can also be iterated directly with `for event in stream:`, which yields events instead of strings. That second form lets code look inside `content_block_delta` events and treat a `thinking_delta`, read through `delta.thinking`, differently from a `text_delta`, read through `delta.text`.